A quality lead reviews a reply that an AI sent to a customer and finds it wrong. She cannot fix the cause unless she can see how the system reached its answer.

Kodif, a customer support automation platform powered by Claude in Amazon Bedrock, emphasizes explainable interfaces, which are screens that let human operators understand and monitor AI decisions. According to Anthropic's Kodif case study, Kodif shows detailed reasoning for every AI action.

With that reasoning visible, support teams can debug issues and improve their knowledge base, the help content that responses draw on, in real time. The quality lead would read the reasoning attached to the faulty reply and, if a help article were the cause, correct it. The case study says that this transparency turns support agents from repetitive task handlers into strategic operators who enhance AI systems.